# How to prepare access to session transcripts through the Compliance API

These steps apply to Claude Enterprise organizations, the only ones that can call the Compliance API session endpoints. The endpoints list sessions from Claude apps and agents (Cowork and Claude Code among them) and give compliance reviewers the transcripts, in support of eDiscovery (electronic discovery) exports and data loss prevention (DLP) enforcement. Coverage of some products is in beta.

1. **Pick the right credential.** Authenticate with a Compliance Access Key. An Admin API key, recognizable by the form `sk-ant-admin01-...`, works with neither session endpoint family, and a call made with one returns 403 Forbidden.

2. **Confirm the scope.** The key must carry `read:compliance_user_data`. If you already call the Compliance API's chat, file, and project endpoints, you have what you need, because they use the same key and scope. No new key, scope, setting, or client update is required.

3. **List sessions across the organization.** An organization-wide listing has no prerequisite. Use `/v1/compliance/apps/sessions/local` for sessions on users' machines and `/v1/compliance/apps/sessions/remote` for sessions in the cloud.

4. **Collect user IDs only if you will filter remote sessions.** Narrowing the remote list to specific people takes user IDs, which come from the List organization users endpoint. Skip this step for local sessions, since the local list offers no user filter.

5. **Plan for reads only.** Both families are read-only, so your integration can retrieve sessions and transcripts through them but cannot change them.